Dividing 1.25 by 0.025 gives 50, and that is the list-price penalty per token when cached content on the Claude API must be rewritten on certain models. The 1.25x figure is the 5-minute cache write as a multiple of the input price; it applies to whatever part of the prefix an invalidating change affects. The 0.025x figure is the cache read rate, which varies by model and takes this value on Claude Fable 5.2, Claude Fable 5.1, Claude Mythos 5.2, and Claude Mythos 5.1.